A customer success manager is arguing for engineering time. His company's product already connects to Claude, and he wants to show what customers would gain if the team also supplied ready-made instructions for using it.

Anthropic's "Complete Guide to Building Skills for Claude" lists four benefits for the users of an MCP integration, the connection that gives Claude real-time data access and tool invocation for a service, once skills are added. Skills are folders of instructions that teach Claude how to use the service effectively. With them, the guide says, pre-built workflows activate automatically when needed, and tool usage is consistent and reliable. Best practices are embedded in every interaction, and the integration has a lower learning curve. The manager can present these four points as the guide's claims when he makes his request.